Every Monday, Tomasz, a support team lead, sets a phone reminder to ask Claude in Slack for the same recurring piece of work. He also skims a busy Slack channel several times a day in case something there needs attention. Both habits depend on him remembering.

Claude Tag, which brings Claude into a team's Slack workspace, supports two capabilities that match these habits: scheduled jobs and channel watching. Scheduled jobs suit the Monday request, and channel watching suits the channel he keeps checking by hand. Both fit the move from one-off requests to work that Claude Tag runs on its own. The guide "Scheduled jobs and channel watching" on claude.com is where Tomasz can read about the two together.